**So if I deny curl and .env reads in Claude Code's managed settings, those are completely blocked everywhere?**

The rules reach every machine that gets the settings, but they have limits. Here is the configuration:

```json
{
  "permissions": {
    "deny": ["Bash(curl *)", "Read(./.env)", "Read(./secrets/**)"]
  }
}
```

It denies curl commands, plus reads of the project's `.env` file and secrets folder. `Bash(curl *)` matches a command as Claude writes it, so it is a match on the command's form. The two `Read` rules apply to Claude Code's file tools and to the file commands it recognizes, `cat` for example. Certain other Bash commands can still read a covered file; `grep -r` run from the containing directory is one.